An online bookshop runs its catalog-cleanup agent on a self-hosted Claude Managed Agents server. A developer adds a small feature that asks Claude for a one-line blurb per title, and reuses the SDK client that already talks to that server. Every blurb request comes back with a `404` error.

The blurb feature calls the Messages API, and a self-hosted Claude Managed Agents server doesn't serve it. Requests to the Messages API, or to any other API outside Managed Agents, return `404` there.

The fix is a second SDK client. The first client stays pointed at the self-hosted server and handles the agent's sessions. The second calls the Claude API, or the inference provider that the shop uses, and carries the blurb requests along with any other calls outside Managed Agents.